Eight failed tries without a quick success is the point at which Claude Code gives up on one kind of diff in a very large git repository, and it makes no further attempts there during that session. The rule came with release 2.1.333, which improved the time Bash commands spend waiting in such repositories. The diff it governs is the Bash edit diff.